`crew-report` is the artifact in which each run of the pull request review crew (anthropics/claude-quickstarts) saves its report. It is kept for 30 days, and the mark check run names the run. The next run reads the report as untrusted, since the job that wrote it ran the pull request's code. It checks each file's size and each finding's name, path and patch, and runs earlier tests only inside the sandbox. The report can add findings but never lowers how many people must approve. With no earlier report (the first run, or one older than 30 days), the whole pull request is reviewed.